**Now that Cowork is merged with chat, I assume the folder it used to save my work into is gone and I have to grant folder access all over again. Right?**

No, the folder is still there. In Claude Desktop with the new Claude experience that merges Claude Cowork and chat, open Settings and look for Storage folder, which is the folder Cowork saved its work to. The folders you gave Cowork access to are listed under Trusted folders.

Keep in mind that Claude reaches your local files only while Claude Desktop is open. The merged experience is reaching Pro, Max, and Ultra plans in stages, and Team and Enterprise plans have it where Chat and Cowork unified is turned on.